**How to halt self-hosted Claude Managed Agents on Kubernetes before a database swap**

During a backup restore, every component has to be down before the restored database replaces the current one. If you swap early, sessions created after the backup can lose their files before you have copied them.

1. Disable automated sync in Argo CD or any similar tool that manages the deployment. Such a tool can revert your changes and restart the things you stop. Keep sync off until everything is running again and the tool's source matches what you deployed.

2. Store the name of the server's Deployment in a shell variable:

   ```bash
   server=$(kubectl -n cma-server get deployment -l anthropic.com/role=server -o jsonpath='{.items[*].metadata.name}')
   echo "$server"
   ```

   When nothing is printed, confirm that `kubectl` is pointed at the correct cluster.

3. Stop the dispatcher, the component that manages sandboxes, and then remove the sandbox pods. Repeat this block once per environment, replacing `cma` after `-n` with that environment's namespace:

   ```bash
   kubectl -n cma scale deployment cma-dispatcher --replicas=0
   kubectl -n cma wait --for=delete pod -l anthropic.com/role=dispatcher \
     --field-selector=status.phase=Running --timeout=2m
   kubectl -n cma delete pod -l anthropic.com/role=sandbox
   ```

4. Scale the servers to zero and wait up to 90 seconds for their pods to go away:

   ```bash
   kubectl -n cma-server scale deployment/$server --replicas=0
   kubectl -n cma-server wait --for=delete pod -l anthropic.com/role=server --timeout=90s
   ```

The order is dispatcher, sandbox pods, servers. Once all three are stopped, you can rename the databases.